**"In process" keeps coming up for self-hosted Claude Managed Agents workers. What does it mean in practice?**

It describes where a session's tool calls run. With in-process execution, the worker that claimed the session also executes that session's tool calls, and it does so in one shared working directory. No separate sandbox is launched per session.

If you followed the self-hosted sandboxes quickstart, you have already seen it: that setup starts a single `ant` CLI worker, which polls continuously and runs every session in one process. The other option is sandbox per session, where a poller launches a fresh sandbox for each claimed session; choose that when you need stronger isolation. Self-hosted workers are in beta on the Claude API and Claude Platform on AWS.